Pricing is where executives slow down when reading a proposal, so an overcrowded pricing slide deserves its own pass. In a deck built by Claude, the fix could be one line item for the implementation fee, another for the annual subscription, and support details reduced to a small note below, all matching the other slides. A single follow-up prompt to Claude that names the slide and these changes requests the edit.